Python-based desktop extensions are an optional feature of Claude Desktop on third-party (3P) with their own network requirements. When they are enabled, the perimeter firewall must allow `github.com`, `objects.githubusercontent.com`, `release-assets.githubusercontent.com`, `pypi.org`, and `files.pythonhosted.org`. The feature also needs `downloads.claude.ai`, unless `disableAutoUpdates` is `true`. Traffic to these hosts is HTTPS on port 443, and the rules can match by hostname (SNI).